**Q: I want Claude to answer from my own documents. I figured an API course would only cover embeddings. Does Claude Academy's course teach keyword-style search too?**

Embeddings are only one part of it. The "RAG and Agentic Search" module of the Claude Academy course "Building with the Claude API" has a lesson on BM25 lexical search as well as one on text embeddings. RAG stands for retrieval augmented generation, and the module begins by introducing it. It then covers text chunking strategies, text embeddings, the full RAG flow and implementing that flow. BM25 lexical search follows, and the module's last lesson is "A Multi-Index RAG pipeline".